**Q: Where do things like consent, monitoring and conflicts of interest show up in the outline that the clinical-trial-protocol skill (anthropics/healthcare) uses?**

All three are in Section 10.1, Regulatory, Ethical, and Study Oversight Considerations. Its twelve subsections, 10.1.1 to 10.1.12, are:

1. Informed Consent Process
2. Study Discontinuation and Closure
3. Confidentiality and Privacy
4. Future Use of Stored Specimens and Data
5. Key Roles and Study Governance
6. Safety Oversight
7. Clinical Monitoring
8. Quality Assurance and Quality Control
9. Data Handling and Record Keeping
10. Protocol Deviations
11. Publication and Data Sharing Policy
12. Conflict of Interest Policy

Section 10 (Supporting Documentation and Operational Considerations) then closes with 10.2 Additional Considerations, 10.3 Abbreviations and 10.4 Protocol Amendment History.